**Tool rounds and compaction timing**

A tool round in a Claude API conversation is open while an assistant turn's `tool_use` block is still waiting for its `tool_result`. Never compact during that interval. The waiting assistant turn has to go back to the API with its thinking intact. This rule belongs to compaction design for models with preserved thinking, such as Claude Fable 5.1 and Claude Sonnet 5.5, on which the API checks replayed `thinking` blocks against the conversation that produced them.